While tidying an older project for a bike-rental company, Tomasz deletes the top lines of the main file by accident and cannot remember which modules the server pulled in or from which paths. The project already depends on v1 of the MCP TypeScript SDK, `@modelcontextprotocol/sdk`.

Anthropic's mcp-builder skill lists five key imports in its Node/TypeScript guide for v1:

```typescript
import { McpServer } from "@modelcontextprotocol/sdk/server/mcp.js";
import { StreamableHTTPServerTransport } from "@modelcontextprotocol/sdk/server/streamableHttp.js";
import { StdioServerTransport } from "@modelcontextprotocol/sdk/server/stdio.js";
import express from "express";
import { z } from "zod";
```

`McpServer` is the class that initializes the server. The two transport classes come from separate paths, `server/streamableHttp.js` and `server/stdio.js`. `express` is a default import, and `z` from `zod` builds the schemas used for runtime input validation. The three SDK paths all end in `.js`. These imports belong to v1; the guide sends new servers to its v2 counterpart.